The finance analyst at a game studio, Ruben, keeps a spreadsheet of the spending caps that he believes apply to the studio's Claude use. He no longer trusts it, and he wants a Go job that reads the caps from Anthropic each morning.

The Anthropic Go SDK lists an organization's effective spend limits with `client.Organization.SpendLimits.Effective.List`. The method takes a context and an `anthropic.OrganizationSpendLimitEffectiveListParams` value and sends GET `/v1/organizations/spend_limits/effective`. One detail can trip up whoever writes the job: the items are typed `anthropic.SpendSummary`, a name without the word "limit" in it. The full return value is a `*pagination.PageCursor[anthropic.SpendSummary]` page together with an `error`.

```go
// query is an anthropic.OrganizationSpendLimitEffectiveListParams
page, err := client.Organization.SpendLimits.Effective.List(ctx, query)
if err != nil {
	return err
}
```